Accuracy is the first requirement when choosing a Claude model to summarize contracts and other legal documents, so a developer should begin with `claude-opus-5-6`, the ID for Claude Opus 5.6. Cost is what can change that choice. A team facing very long agreements, or a great many of them, can test a smaller model instead, and Anthropic names Claude Haiku 5.5, with the ID `claude-haiku-5-5`, as an example.